An existing serverless architecture on AWS made Amazon Bedrock a natural place for one accounting firm to deploy its AI applications. The modern architecture was already in place before the firm picked a model, and the model it selected on Bedrock was Claude. Anthropic's Claude Platform case study tells this account of Armanino, one of the largest accounting firms in the United States.